# Plugin Marketplaces and Desktop Extensions Compared (Third-Party Claude Desktop)

Administrators of third-party (3P) Claude Desktop deployments control plugin marketplaces and Desktop Extensions with different keys. July 2026 releases changed both.

| | Plugin marketplaces | Desktop Extensions |
|---|---|---|
| What it is | A source from which users get plugins | A `.dxt` or `.mcpb` file |
| Key | `allowedPluginMarketplaces` (beta) | `isDesktopExtensionEnabled` |
| Change in v1.19367.0 (2026-07-07) | Could be delivered per user through the bootstrap server | Stopped loading unless the key is `true` in managed configuration |
| Breaking? | Not marked as breaking | Yes |

**Marketplaces.** The list can come from MDM (device management) provisioning or, since v1.19367.0, from the bootstrap server that delivers configuration to the app. Per-user delivery lets different people receive different marketplaces. When a bootstrap response leaves `allowedPluginMarketplaces` out, the marketplaces provisioned by MDM stay in place, so omitting the key does not clear them.

Version 1.21459.0 (2026-07-14) then made several marketplaces easier to use together. Organization plugins gained an All tab for browsing and searching every configured marketplace in one view. Plugins were also labeled with their source marketplace, which allows filtering when more than one marketplace is configured.

**Extensions.** Before v1.19367.0, Desktop Extensions loaded by default and only the install UI was blocked. A deployment that relied on that behavior lost its extensions on update until an administrator set `isDesktopExtensionEnabled` to `true`. The marketplace key does not stand in for this setting.